**Captured request bodies as preserved-thinking evidence**

Captured request bodies are the raw material for locating history edits that invalidate reasoning on Claude models with preserved thinking, such as Claude Fable 5.1 or Opus 5.5. On these models, each `thinking` block's `signature` records the conversation that produced it. A usable capture takes a few ordinary conversations and holds all of their requests, ordered as they were sent, in the JSON form that crossed the wire. Assistant turns keep their `thinking` blocks and `signature` values exactly as the Claude API returned them.